**I deleted a Claude Tag memory file and made the Slack channel private. That wipes everything, right?**

It doesn't. Claude Tag keeps two separate records: memory files, which hold the notes it saves as it works, and transcripts. Deleting a memory file leaves the transcripts in place.

Changing the channel's visibility doesn't relocate anything either. When a channel switches between public and private, whatever was already saved stays where it is, so a note that went into the shared workspace memory while the channel was public remains there.

Deleting Claude Tag's stored data happens at the workspace or channel level, so that is the level to work at when you want the stored data removed.